**Q: We keep hitting a requests-per-minute ceiling with Claude in Amazon Bedrock, and a few calls errored out too. Is that one conversation or two, and with whom?**

Both issues go to AWS. On Claude in Amazon Bedrock, which serves the Messages API on the `bedrock-mantle` endpoint, AWS enforces requests-per-minute (RPM) limits on the Bedrock side, and AWS Support is the team that adjusts them.

For the failed calls, contact AWS Support or your AWS account team. Send two things with the request: your AWS account ID, and the `request-id` from each API response that failed. If five calls failed, collect all five `request-id` values before you write in.